**I accepted the addendum and enabled the Claude Opus 5.6 model card on Google managed Claude. What's the last API call for data sharing, and will it disturb my logging setup?**

Send a `setPublisherModelConfig` request for `claude-opus-5-6`. On Claude Models on Google Cloud (Google managed), you need one for every location you use, so calling both `global` and `us` means two requests. Set these fields:

| Field | Value |
| --- | --- |
| `publisherModelConfig.dataSharingEnabledProvider` | `ANTHROPIC` |
| `updateMask` | `dataSharingEnabledProvider` |

Whether logging survives depends on `updateMask`. Omit it, and the request replaces your other settings for the model, logging among them. Include it with the value shown to avoid that. Once data sharing is on, Anthropic can access your prompts to Claude Opus 5.6 and its responses.